**Q: I'm new to all this. Since `/maker-setup` clones a GitHub repo, I need to install git before setting up my Cardputer, don't I?**

No, `git` is not required. When `git --version` fails, the `/maker-setup` command in Anthropic's cwc-makers plugin falls back to downloading the GitHub tarball with `curl` and `tar`. Both come pre-installed on macOS, Linux and Windows 10+.

Python is the real prerequisite, since the plugin's m5-onboard skill can do nothing without an interpreter. The skill makes that Claude's job: it tells Claude to run `python3 --version` / `python --version` and, if that fails, to install Python with the host's native package manager before running any `scripts/*.py` invocation.